Omar manages databases for a media company. A colleague asks whether the new Claude Code sign-in server can really write to the Postgres instance he provisioned, and he would rather not wait for a developer's failed login to find out.

The server is Claude apps gateway, where PostgreSQL backs the device sign-in flow. Requesting a device authorization, the second of its verification checks, answers the question:

```bash
curl -s -X POST https://claude-gateway.internal.example.com/oauth/device_authorization | jq
```

```json
{
  "device_code": "…",
  "user_code": "WDJB-MJHT",
  "verification_uri": "https://claude-gateway.internal.example.com/device",
  "verification_uri_complete": "https://claude-gateway.internal.example.com/device?user_code=WDJB-MJHT",
  "expires_in": 600,
  "interval": 5
}
```

A response of this shape confirms that device sign-in works and that Postgres is reachable and writable. When this is the first check to fail, either the gateway can't reach Postgres or the role can't write, so Omar checks the connection string and the grants. Windows PowerShell users run `curl.exe` in place of `curl`.